**The `slch_` and `slws_` prefixes in the Claude Tag API**

`slch_` and `slws_` begin the IDs that the Claude Tag API assigns: `slch_` for a Slack channel and `slws_` for a Slack workspace. These IDs are the API's own and are separate from the IDs that Slack uses. A channel or workspace receives one only after it is set up, which means that Claude Tag holds a settings record for it. Before setup, it has no ID in this API. The Claude Tag API is in beta and is limited to Claude Enterprise organizations.